**Field by field: a GitHub Actions federation rule in the Admin API (Python)**

In workload identity federation (WIF), a federation rule decides which GitHub Actions tokens may be exchanged for access and what that access is. Rules are created under `client.beta.organization`, and only an `org:admin` OAuth token can create them. Below, `issuer` and `sa` are an issuer and a service account created earlier.

```python
client.beta.organization.federation.rules.create(
    name="gha-deploy",
    issuer_id=issuer.id,
    match={"audience": "https://api.anthropic.com",
           "claims": {"repository_id": "<repo-id>", "repository_owner_id": "<owner-id>",
                      "ref": "refs/heads/main", "event_name": "push"}},
    target={"type": "service_account", "service_account_id": sa.id},
    workspace_id="wrkspc_...",
    oauth_scope="workspace:developer",
    token_lifetime_seconds=600,
)
```

**`match.audience`.** Whatever value appears here, the workflow has to request the same one for its token. In this rule that is `https://api.anthropic.com`.

**`match.claims`.** Four claims identify the job. They are used in place of `subject_prefix`, because GitHub writes the subject (`sub`) in several formats.

- `repository_id` and `repository_owner_id` are written in quotes, since claim values are strings. Run `gh api repos/OWNER/REPO --jq '.id, .owner.id'` to get both.
- `ref` limits the rule to `refs/heads/main`. Every job that a push to main starts will match, so main needs protection.
- `event_name` must stay. Outsiders can start some other events on main, and `"push"` keeps those out.

**`target`.** This names the identity, here the service account whose ID is `sa.id`.

**`workspace_id`, `oauth_scope`, `token_lifetime_seconds`.** Together these set the resulting access: one workspace, the `workspace:developer` scope and a lifetime of 600 seconds. Token exchange succeeds only when the targeted service account belongs to the workspace named in `workspace_id`.